An in-house lawyer at a logistics firm is finishing a demand letter to a customer who has not paid. One paragraph makes a legal argument, but where a case or statute should appear there is only a bracketed note. He wants to know what is expected of him.

The letter was drafted with the Litigation Counsel Plugin (litigation-legal) from Anthropic's claude-for-legal repository, and the note follows this form:

```
[CITE: specific cite needed]
```

This marker is a placeholder for a legal authority. Counsel fills it or confirms it before sending. The plugin's README classes it as an action item rather than a disclaimer, and says a draft with unresolved markers is not final however polished it reads. The lawyer supplies or confirms the authority at each `[CITE: ...]` marker, and only then sends the letter.